"Ship your first Managed Agent," the May 7, 2026 workshop at Code w/ Claude in San Francisco, set out three takeaways in its session description. Attendees were told they would leave with a running agent, the mental model for the server-side loop of Anthropic's Managed Agents platform, and a roadmap to production features. The description gave subagents, vaults and memory as examples of those features.